# Briefing: What the zoom-cobrowse-sdk Skill Contains

**Subject.** `zoom-cobrowse-sdk` is a reference skill for building with the Zoom Cobrowse SDK, which lets a support agent browse a web page together with a customer. It ships in the partner-built Zoom plugin for Claude, in the GitHub repository anthropics/knowledge-work-plugins.

**Layout.** The directory `cobrowse-sdk/` begins with `SKILL.md`, the entry point, and `get-started.md`, the setup guide. Four folders follow:

- `concepts/` explains the two roles pattern, the session lifecycle, JWT authentication and distribution methods.
- `examples/` collects working examples.
- `references/` holds the API, settings, event and error references, plus official Zoom documentation that was crawled.
- `troubleshooting/` addresses common issues, error codes, CORS and CSP, and browser compatibility.

**Settings.** The skill ties each of three features to initialization settings described in `references/settings-reference.md`. The setting `remoteAssist` belongs to remote assist, which lets agents control the customer's page. The setting `piiMask` is the one cited for hiding sensitive data from agents. Annotation tools have a pair, `allowAgentAnnotation` and `allowCustomerAnnotation`.

**Selected session errors.** Three names in the skill's session category end in COUNT_LIMIT. SESSION_COUNT_LIMIT is 1004, SESSION_CUSTOMER_COUNT_LIMIT is 1012 and SESSION_AGENT_COUNT_LIMIT is 1013, so the customer and agent variants are consecutive. SESSION_DUPLICATE_USER carries the number 1015. Another two names end in IN_PROGRESS: code 1002 stands for SESSION_CONNECTING_IN_PROGRESS, and code 1017 stands for SESSION_CANCELING_IN_PROGRESS. The skill's index links all six to entries in `troubleshooting/error-codes.md`.